**The tunnel client for our Claude Enterprise MCP tunnel logs `HTTP 403 Forbidden`. I figured the token was bad and I'm about to request another one. Will that clear it?**

A fresh token won't help with a 403 from the tunnel client. Go through each restriction that your organization uses:

* **IP allowlist:** if an egress address is missing, ask an Owner (Owner or Primary Owner in claude.ai) to add it.
* **Forward proxy:** allow WebSocket upgrades.
* **Tenant Restrictions:** if the forward proxy applies such a list, include the organization that the tunnel belongs to.

Replacing the connect token is the fix for a different line, `HTTP 401 Unauthorized`.